**`/model` picks that don't carry to a new session**

`/model` saves a default in Claude Code when you press `Enter` in the picker, yet a new session can still start on another model. Check these causes:

- The pick lasted one session, because you pressed `s` in the picker or started with `--model`.
- Project or managed settings, `ANTHROPIC_MODEL` in your shell, or the organization default takes priority.
- The choice didn't save.
- You resumed a session.
- A newer model replaced your pick.